A crossword hint generator can reach Claude in several ways, and its developer wants one config flag meaning "run the model in the US". He is checking which of his backends can honor it, including an old path written with the OpenAI SDK.

The matching parameter is `inference_geo`, which controls where model inference runs for a request on Claude 4.6 and later models. It is available on three platforms:

* the first-party Claude API
* Claude Platform on AWS
* Claude Models on Google Cloud (Anthropic managed)

It is not available through the OpenAI SDK compatibility endpoint. That old path has to become a Messages API call before the flag can map to the parameter, for example in Python:

```python
client = anthropic.Anthropic()

response = client.messages.create(
    model="claude-opus-5-6",
    max_tokens=1024,
    inference_geo="us",
    messages=[{"role": "user", "content": "Hint for 7 across: HARBOR"}],
)
```